A short-story app depends on generated chapters carrying Claude's text watermark. The developer is testing Claude through an official OpenAI SDK, and the existing code adjusts `temperature` and `top_p` for each genre.

Those settings can work against the goal. In Claude's OpenAI SDK compatibility layer, which lets an OpenAI SDK call the Claude API, text generated for a request that sets `temperature` or `top_p` to something other than the Claude API's default might not carry the text watermark. Whether that happens depends on the model.

Anyone relying on the watermark should leave both parameters out of the request, so the developer deletes the per-genre values. A separate rule points the same way on Claude 4.7 and later models and Claude Mythos Preview, where a `temperature` below 1 or a `top_p` other than `0.99` returns a 400 error.